**Which environment variables matter if I call `handle_item()` on an `EnvironmentWorker` without passing anything? Context: Claude Managed Agents, self-hosted sandbox.**

`handle_item()` services one already-claimed work item, and it fills in whatever you omit from these places:

| Omitted value | Fallback |
|---|---|
| Work ID | `ANTHROPIC_WORK_ID` |
| Environment ID | `ANTHROPIC_ENVIRONMENT_ID` |
| Session ID | `ANTHROPIC_SESSION_ID` |
| Key | the worker's own `environment_key`, then `ANTHROPIC_ENVIRONMENT_KEY` |
| Per-session secret | `ANTHROPIC_WORK_SECRET` |

The key is the one value with two fallback steps. If you constructed the worker with an `environment_key`, that value is used, and `ANTHROPIC_ENVIRONMENT_KEY` is consulted only after it. These fallbacks are why the method needs no arguments inside an `ant beta:worker poll --on-work` container.